# How to deploy the EFS CloudFormation template for your own organization

These steps create an S3 bucket for Enterprise Frontier Safeguards (EFS) on Claude Platform when the bucket serves your whole organization and needs no user profile ID.

1. **Get the template from the Claude Console.** Do not use the copy shown in Anthropic's documentation. That copy is for reading, and `o-xxxxxxxxxx` replaces Anthropic's AWS organization ID in it. Leave the Console's file unchanged.

2. **Fill in `OrganizationId`.** This is your Anthropic organization ID, not an AWS Organizations ID. The roles that Anthropic assumes demand an external ID derived from it on each assume-role call, so a wrong value locks Anthropic out of them.

3. **Fill in `BucketName`.** Use the name that you entered in the Console. It may contain lower-case letters, digits and hyphens, and no dots.

4. **Get `RoleDigest`.** These 20 characters (digits and `a` to `f`) make the stack's role names unique, and Anthropic cannot find the roles under any other value. With no user profile ID, you can take it from the Console's command or compute it in bash or zsh. On a Mac that lacks `sha256sum`, use `shasum -a 256`.

```bash
printf %s 'anthropic-efs:<OrganizationId>/<BucketName>' | sha256sum | cut -c1-20
```

5. **Deploy one stack.** The Console's command is this one with your values filled in, and it may add options.

```bash
aws cloudformation deploy --stack-name anthropic-storage-<RoleDigest value> \
  --region us-east-1 --template-file <file> \
  --capabilities CAPABILITY_NAMED_IAM \
  --parameter-overrides OrganizationId=... BucketName=... RoleDigest=...
```

Replace `us-east-1` if the Console shows a different region. A bucket passes the check only in the region entered in the Console.

6. **Press Test setup** in the Console.